# Comparing the Three Middle Courses in anthropics/courses

Three of the five courses in Anthropic's GitHub repository anthropics/courses have prompts as their subject. They hold the second, third and fourth places in Anthropic's suggested order, and each has a different aim.

| Position | Course | Aim | Alternate version linked in the README |
|---|---|---|---|
| 2 | Prompt engineering interactive tutorial | Teach key prompting techniques step by step | AWS Workshop version |
| 3 | Real world prompting | Incorporate prompting techniques into complex, real-world prompts | Google Vertex version |
| 4 | Prompt evaluations | Write production prompt evaluations | None linked |

The Prompt engineering interactive tutorial is about the techniques themselves. Anthropic describes it as "a comprehensive step-by-step guide to key prompting techniques." The repository's README also links to an AWS Workshop version of the tutorial.

Real world prompting moves from techniques to their application. Students learn how to bring prompting techniques into prompts that are complex and drawn from the real world. A Google Vertex version of this course exists in the same repository, on the branch named `vertex`, at `https://github.com/anthropics/courses/tree/vertex/real_world_prompting`.

Prompt evaluations shifts from writing prompts to assessing them. A prompt evaluation is a way of measuring the quality of a prompt, and this course teaches how to write such evaluations for production.

The two alternate versions are easy to confuse. AWS Workshop goes with the second course, the interactive tutorial, while Google Vertex goes with the third, Real world prompting.